How long Claude's saved notes are kept is the developer's decision when those notes live in storage that the application controls. An application can, for example, periodically delete files that haven't been accessed in a long time. This control over data retention comes from the client-side design of the memory tool, the Messages API feature that lets Claude carry information across conversations in files under `/memories`.